**Should I parse `retry-after` myself before sleeping?**

*I've always written that logic by hand for HTTP APIs, and I'm about to do it again around the Anthropic Rust SDK.*

The SDK's automatic retries already read it. Two response headers influence what happens:

- `retry-after` determines how long the SDK waits between attempts. Without it, the wait is a short exponential backoff.
- `x-should-retry`, with the value `true` or `false`, is followed instead of the status code whenever a response includes it.

So a response carrying `x-should-retry: false` isn't retried even if its status is normally retryable, such as a 429. By default the SDK makes up to two retries, three attempts in all. The Rust SDK is in beta, and minor releases before version 1.0 can include breaking changes.